**Two places to look per thread: which holds what?**

*I keep mixing these up. For a thread in a Claude Managed Agents (beta) dynamic workflow run, where is the task and where is the persona?*

A thread is one agent's isolated event stream, and what the workflow handed it shows up in two spots. The first input is an `agent.thread_message_received` event, and you find it on that thread's own stream. The prompt is the `system` field on the thread's `agent`, but it shows what the workflow wrote only when the workflow defined that agent itself. For any other agent, rely on the first input to see what the workflow told it. Reading either one costs no paid turn in the session.